**`is*()`, `as*()`, and visitors on Java SDK v3 unions**

`is*()` methods, `as*()` methods, and the visitor are how Java code tells apart the variants of a union, a type that holds one of several classes. All three are unchanged in Claude Java SDK v3 (API version `2026-10-21`). The unions do lose something on the construction side. Where a member class has no required field after its single-member `type` enum was removed, the overload that accepted that enum, such as `ofAlwaysAllow(type)`, no longer exists.